**How many tools in D&B Risk Analytics for Claude? Any naming pattern?**

Twenty-four. The Claude marketplace listing for Dun & Bradstreet's D&B Risk Analytics plugin names 24 tools, and all of them follow one pattern: each name starts with the prefix "RA" and ends with the suffix "Tool". The first three in the list are `RAPortfolioTool`, `RASearchTool` and `RAOverviewTool`. Further down sits `RAHistoryTool`, built the same way, with a subject word placed between the prefix and the suffix. The pattern holds through to the final entry, `RAScreeningAlertsTool`.